**My coding agent is usually mid-debug when its history gets long. Won't a summary mangle the stack trace it was just looking at?**

It doesn't have to. On-demand compaction, which the Messages API released in beta on the Claude API on September 14, 2026 under the `compact-2026-09-04` header, returns a signed `compaction` block that summarizes the messages you send. The release allowed recent turns to stay word for word after that summary. A later request can therefore start with the `compaction` block and continue with the latest turns, stack trace included, in their original text.

Thinking comes with a condition. On models with preserved thinking, the thinking in those kept turns can stay valid, so check that your model is one of them before relying on it.